**Q: I was reading the prompts/ folder of Clinical Trial Forecast and they mention tools my setup lacks. Do I need all of them?**

You don't. The prompts in this skill from Anthropic's anthropics/life-sciences repository name connectors called `clinical_trials`, `pubmed`, `biorxiv`, `chembl` and `fda`, plus tools called `WebSearch` and `web_fetch`, and a task may have none of them. The skill tells each sub-agent to map every name onto what it is allowed to use. `WebSearch` becomes `web_search` if that is allowed, and `web_fetch` is likewise used only if allowed. The `biorxiv`, `chembl` and `fda` connectors carry the same condition. Any other named tool that the sub-agent lacks or may not use is skipped.